A physician newly appointed to her hospital's technology committee wants to know what has helped AI vendors get approved elsewhere. Anthropic's Carta Healthcare case study calls clearing hospital IT and AI review boards a prerequisite for any system handling patient data, and it describes how Carta cleared them with Claude. Andrew Crowder, Carta's Vice President of Engineering and CISO, said: "While other models were available in Amazon Bedrock, no other model showed the capability for reasoning and understanding we found in Anthropic's models." He added that "the published research on bias and model alignment has allowed us to pass rigorous hospital AI reviews." The case study credits the combination of security infrastructure, reasoning capability and documented alignment research.